**Q: First hire in a state we've never had anyone in. What does /hiring-review do?**

It flags the gap. The hiring-review skill in the employment-legal plugin of Anthropic's claude-for-legal repository tells Claude to look up the hire's state or country in the jurisdiction table kept in `~/.claude/plugins/config/claude-for-legal/employment-legal/CLAUDE.md`. When the place is missing from the table, it counts as a new jurisdiction, and Claude is told to raise this flag:

"First hire in [state]. The jurisdiction table doesn't cover this. Research needed before offer goes out."

The timing in that message matters: the research is supposed to happen before the candidate receives the offer.